A freelance developer has inherited a slow online shop. Tonight she only wants an opinion on one suspicious function; next week she may tackle the whole project. Where should she start each time?

Anthropic's October 6, 2025 article "Optimize code performance quickly" offers two entry points. For immediate performance analysis, she visits Claude.ai, the free web interface, pastes the slow function, and gets complexity analysis and optimization recommendations. That works in any browser with no setup, which suits tonight's question.

For comprehensive optimization, she installs Claude Code:

```
npm install -g @anthropic-ai/claude-code
```

Claude Code is an agentic terminal tool that analyzes project-wide performance patterns and directly implements optimizations across multiple files, so it fits next week's larger job. After installing, she launches it by running `claude` in the project.